**Q: A few very long responses made my grading script throw an exception during a Claude API eval. I count those as fails, since the model rambled. Is that fair?**

It isn't, because the thing that broke was your grader. Record a grader crash as an error:

```
status: error
```

Counting it as a model failure charges the model for a fault in the scoring code and lowers its score on outputs nobody actually graded.

Then fix the underlying problem. A grader must cope with the longest output a model might produce, without truncating it, timing out or crashing. Truncation and timeouts belong on that list along with exceptions, so test all three by giving the grader a very long output.